Finance is an audience in the routing table of notify-templates, a skill of the StockPilot inventory-agent workshop in anthropics/cwc-workshops, and the conditions for contacting it are narrow. A notification goes there only if the balance of open purchase orders for one supplier would exceed $100k, or if duplicate purchase orders are suspected. The table row ends with the words "Nothing routine."